The bio-research plugin's Optimization Function Selection skill, in Anthropic's knowledge-work-plugins repository, flags two warning signs that involve mismatched evaluation criteria. One is that the researcher and their PI (principal investigator) hold different frameworks for judging the project but haven't discussed it. The other is applying basic science metrics to a tool, or tool metrics to basic science work.